**TypeScript Agent SDK: how do I compact a conversation and know it worked?**

Use two `query()` calls. The first builds history, because `/compact` summarizes older messages and needs some to work with. The second continues that conversation with `continue: true` and sends `/compact`:

```typescript
import { query } from "@anthropic-ai/claude-agent-sdk";

// Run after an earlier query() has built history
for await (const message of query({
  prompt: "/compact",
  options: { continue: true, maxTurns: 1 }
})) {
  if (message.type === "system" && message.subtype === "compact_boundary") {
    console.log("Pre-compaction tokens:", message.compact_metadata.pre_tokens);
    console.log("Trigger:", message.compact_metadata.trigger);
  }
}
```

The system message with subtype `compact_boundary` is your confirmation. The Claude Agent SDK yields it only when compaction ran. Read `message.compact_metadata.pre_tokens` for the token count before compaction and `message.compact_metadata.trigger` for what triggered it, for example `manual`.